**Designing a table for Claude review cases. Which fields does each one have?**

Each object in the `data` array returned by the Claude API's List Review Cases endpoint (`GET /v1/compliance/review/cases`, beta) has eleven fields:

- `id`: the case ID (`rvc_...`)
- `type`: always `"compliance_review_case"`
- `created_at` and `updated_at`: when Anthropic sent the case and when it last changed
- `organization_id` and `workspace_id`: where the flagged messages came from
- `policy_categories`: why they were flagged
- `status`: open or closed
- `transcripts`: the flagged messages
- `enforcement_actions`: the actions Anthropic recorded
- `enforcement_action`: deprecated in favor of `enforcement_actions`

Allow nulls for `workspace_id`, which is null when the messages have no workspace and can be null for the default workspace, and for `enforcement_action`.